**A runbook with a missing step**

An agricultural-sensor company's runbook for a hijacked administrator account has one line: sign the person out of Claude everywhere. Reviewing it, an engineer remembers that this administrator also created credentials for automation.

Those need a second line. The Claude Enterprise Admin API's sign-out request (`POST /v1/organizations/users/{user_id}/sign_out`, in beta) doesn't end API keys. They keep working afterward, and that includes Admin API keys that the signed-out person created.

An Enterprise Admin API key stops when it is deleted. The steps for the runbook are:

1. In claude.ai, open **API** under **Organization settings** (https://claude.ai/admin-settings/api-access) and delete the key in the **Keys** section.
2. If the key isn't listed there, delete it on the API keys page of admin.claude.com (https://admin.claude.com/api-keys).

The sign-out still handles the person's sessions, trusted devices, and OAuth tokens for this organization.